Fatima's product-catalogue agent pulls in about 40,000 tokens per call because its search tool returns every matching item. She takes that as proof that the agent must stay separate.

The context test in the audit of Anthropic's single-agent-loop-kit offers a rough guide. Reading tens of thousands of tokens per call (logs, long documents, big search results) qualifies a subagent for its own context, and a few thousand does not. Her figure is in the qualifying range.

Before settling on that, though, the audit asks whether the tool could simply return less by filtering, searching or paginating. If it could, the better plan is often `fold`, which turns the subagent into a skill or tools in the main agent, paired with a better tool. The audit puts that to the owner as an open question.